Unexpected agent behavior, a question about consumption, and a need to centralize telemetry each call for a different tool in Claude Managed Agents (beta). If you want to look at an agent's actions with no code, and you are a Developer or Admin, open the Claude Console session viewer. If you want to know what the work used up, read the `usage` totals on the session. If turns, model requests, and tool uses should show up in an observability platform you run, set up OpenTelemetry tracing.